`client.beta.sessions.events.send`, a method in the beta namespace of the Anthropic TypeScript SDK, sends events to a session and can be nested under an application's OpenTelemetry span. It takes the session's ID and an object with an `events` array. Awaiting it inside a `startActiveSpan` callback places its SDK span beneath the application span.

```typescript
// tracer = trace.getTracer("my-service"); session is an existing session
await tracer.startActiveSpan("summarize_issues", async (span) => {
  try {
    await client.beta.sessions.events.send(session.id, {
      events: [{ type: "user.message", content: [{ type: "text", text: "Summarize the open issues" }] }],
    });
  } finally {
    span.end();
  }
});
```